**Making the case for API-managed Claude settings in Slack**

*Q: My lead asked why we'd automate Claude's Slack configuration when claude.ai already has settings. What do I tell her?*

The Claude Tag API (beta, Claude Enterprise organizations only) lets you fit Claude to each team without editing each channel in claude.ai. It changes whether Claude is on and how it behaves, such as its instructions and model. It fits when you need Claude on or off in one channel, want the same behavior across a workspace's channels, must approve each channel before Claude answers there, or keep your Slack configuration in a repository. Two caveats apply. If you already use Terraform, manage Claude Tag with Terraform instead. And leave a setting alone when the channel should inherit it from its workspace and the organization's defaults.